Caching, streaming and prompt trimming are already in place in a job-posting writer built on the Claude API, and its developer starts reading Claude Platform's release notes from the oldest entry in search of more speed. It is slow going.

The relevant span is narrower. The entries to scan are those dated since the release of the model the code runs now. The features overview page is the second place to look for a feature, model or setting that is new to the project.

Both pages are long, so saving each one to a file and searching it works better than reading it whole. When the developer reports back to her team, she states what was scanned: which pages, and the span of dates she actually read.